Whether a law school clinic accepts a case is a decision that Anthropic's clinic plugin leaves outside its intake tool. What the tool does supply is structure for the intake: templates for each practice area, spotting of issues that cross areas, flags for conflicts, and triage. In Claude for Law School Clinics, students get this by running the `/client-intake` command.